**List plugins returned zero rows but `next_page` wasn't null. Do the SDKs and CLI cope with that, or is it on me?**

It depends on the client. In the Plugins API for Claude Enterprise, List plugins (`GET /v1/organizations/plugins`) can return fewer than `limit` rows, or none at all, while the `next_page` cursor is still set. A short or empty page is therefore not always the last one.

The list iterators in every SDK except PHP allow for this and keep requesting pages while `next_page` is set. The CLI does the same, except with `--format raw`. In PHP and with cURL, you request each page yourself: pass the response's `next_page` as `page`, and stop only when `next_page` is `null`.